Two references disagree for the developer of a moving-company quote assistant: the latency guidance bundled in the `claude-api` skill suggests one thing about a feature's availability, and a page fetched minutes ago says another.

`/claude-api latency-optimize` settles this in favor of the fetched page. Availability, parameters, headers, limits and prices on the Claude API can all change, so the workflow takes them from a page fetched in the current session. Neither memory nor its own guide is the basis for such facts, and a fetched page wins over the guide in any conflict.

Finding the right page is built in. Each lever, meaning each kind of change that might shorten the wait, names its row in the skill's list of live sources. For the quote assistant, the freshly fetched availability is what the proposal uses.